**Finding the raw transactions behind a TRES rollup**

To check exactly which raw transactions went into an aggregated rollup entry, a TRES Finance user has to open the TRES dashboard. The MCP connector that Claude works through in the tres-rollup-rules skill for Claude Code does not expose that detail. Rollups are non-destructive, so the original sub-transactions still exist, and the place where they are visible is the Rollup Breakdown report.